Remote Control is switched off in Claude Code any time `ANTHROPIC_BASE_URL` names a host that is not `api.anthropic.com`, and nothing that the host forwards changes this. The rule affects teams that authenticate through an LLM gateway at such an address. Apart from features that Claude Code disables on its own, a gateway session has whatever the provider behind the gateway supports. A further condition applies to features like the Advisor (deprecated, turning off starting in January 2027), which need the gateway to pass requests along intact.